**Scope expansion and new members in the MCP Filesystems Working Group**

Scope expansion and WG Member approval are two decision types in the charter of the Model Context Protocol (MCP) Filesystems Working Group, and each has a different owner. Expanding the scope requires Core Maintainer approval. Approving a new WG Member, which is the group's listed membership level, rests with WG Member sponsors. Neither decision is among those that the group's Leads take autonomously.